**`client.beta.models.list(betas=...)` in the Claude Python SDK**

`client.beta.models.list()` is the Python call that lists models with beta headers on API version `2026-10-21`, first used by version 2.0.0 of the `anthropic` package. Its non-beta siblings, `client.models.list()` and `client.models.retrieve()`, raise `TypeError` when given `betas`, and a type checker flags the argument. The `betas` key is also gone from `anthropic.types.ModelListParams`.

```python
page = client.beta.models.list(betas=[beta])
```